A translation agency's workflow tool just adopted Claude Opus 5. It matches glossary terms, checks translated manuals for consistency and maintains its own file-conversion code through an agent. The config file still holds values tuned for an older model.

Those values should be replaced by a fresh effort sweep, meaning a run of the team's evals at different settings of `output_config.effort`. Claude Opus 5 accepts all five levels: `low`, `medium`, `high`, `xhigh` and `max`. The default, `high`, is the place to begin. Demanding coding and agentic work, such as the file-conversion agent, can step up to `xhigh`, and `max` is for a task that justifies unconstrained token spending.

For cost and speed, the main control on Claude Opus 5 is to use `low` and `medium` liberally. Any feature whose evals show that quality holds, glossary matching perhaps, can run at one of those levels.